**Q: New to the Zoom Web SDK here. How do I make breakout rooms from JavaScript, and can I pick what they're called?**

Call `ZoomMtg.BreakoutRoom.createBreakoutRoom`. The value of `data` decides the naming, as the Breakout Rooms reference in the Zoom plugin for Claude shows. A number creates that many rooms with auto-generated names, so `data: 5` gives five rooms named Room 1, Room 2 and so on. An array of objects such as `{ name: 'Engineering' }` creates rooms with the names you choose:

```javascript
ZoomMtg.BreakoutRoom.createBreakoutRoom({
  data: [
    { name: 'Engineering' },
    { name: 'Design' },
    { name: 'Product' }
  ],
  success: (response) => console.log('Rooms created:', response),
  error: (error) => console.error('Error:', error)
});
```